Python's `anthropic.RateLimitError` stands for HTTP status 429 in the Anthropic SDK (latest version). Because the Messages API sends `enforced_spend_limit_reached`, the error code for the monthly spend cap, with a 429, this class would catch that error as well. Listing the spend-cap class above it limits `RateLimitError` to the remaining 429 responses:

```python
client = anthropic.Anthropic()

try:
    client.messages.create(
        model="claude-opus-5-6",
        max_tokens=1024,
        messages=[{"role": "user", "content": "Hello, Claude"}],
    )
except anthropic.EnforcedSpendLimitReachedError as e:
    print("Monthly spend cap reached:", e.api_message)
except anthropic.RateLimitError as e:
    print("Rate limited. Request ID:", e.request_id)
```